**Which of two build tickets applies**

An elevator-maintenance company uses Claude through Microsoft Foundry and wants technicians to ask about service history kept on a remote tool server. The backlog holds two alternative tickets: build a hosted agent, or make direct API calls.

For reaching that server, the relevant feature is the MCP connector, which connects Claude to remote Model Context Protocol (MCP) servers. On Microsoft Foundry it is listed only for the Messages API, in beta, for all models. Managed Agents is not listed there, so the direct-call ticket is the one that fits.

Each request passes `mcp_servers` with a matching `mcp_toolset` in `tools`, and sends a required beta header: `mcp-client-2026-11-21` or `mcp-client-2025-11-20`. The `mcp-client-2026-09-15` header is not listed for Foundry. If the server uses OAuth, the company's code gets and refreshes the token passed as `authorization_token`.